# Code review: adding prompt caching to a baseline Claude agent

**Context.** The agent under review uses the Anthropic Python SDK and matches the unoptimized baseline in the Claude Cookbook guide "Cost Optimization on the Claude API" (August 9, 2026): Opus at effort=high, a full tool loop, no prompt caching and no context management. Later savings are measured against that baseline. The change introduces prompt caching, which reuses tokens on later requests instead of reprocessing them.

**Submitted code**

```python
system = SYSTEM_PROMPT
extra = {}
if cache:
    extra["cache_control"] = {"type": "ephemeral"}
r = client.messages.create(model=model, max_tokens=4096, system=system,
                           tools=tools, messages=messages, **extra)
```

**Comment 1: placement is right.** `cache_control={"type": "ephemeral"}` is passed as a top-level parameter of the Messages create call, the same way the guide's agent turns caching on for a request. Leaving it behind a flag keeps the uncached baseline reproducible.

**Comment 2: add an explicit breakpoint.** To let later tasks in the eval read the static prefix from cache instead of rewriting it, send `system` as a list of blocks and mark the text block.

**Comment 3: reset the cache per trial.** Nothing here separates one trial's cache from the next. The guide resets the cache for a fair comparison by putting a nonce, a unique value from `time.time_ns()`, at the very start of the system prompt. Generate it once per trial so that tasks within a trial still share a prefix.

**Suggested revision**

```python
nonce = time.time_ns()  # once per trial
system = f"[trial {nonce}]\n\n" + SYSTEM_PROMPT
if cache_system:
    system = [{"type": "text", "text": system,
               "cache_control": {"type": "ephemeral"}}]
```